Dividing a bonus by the total hours worked during the bonus period gives the per-hour amount it adds to the FLSA regular rate, the figure on which overtime is computed. The method applies to non-discretionary bonuses, which include commissions, shift differentials, contest awards, attendance and productivity bonuses, and most bonuses that a reasonable employee would expect as a matter of course. Anthropic's wage-hour-qa skill, in the claude-for-legal employment-legal plugin, sets out this rule and cites §207(e)(3) of 29 U.S.C. together with 29 C.F.R. §778.211.